Admin API credentials for managing Claude Platform workspaces come in several forms. A Console Admin API key works, and so does an access token with the `org:admin` scope. A personal key or a service account key also works if it is scoped to the organization, and in that case it has the permissions of the user or service account it belongs to. Any key whose scope is a single workspace is unusable here, and that includes workspace keys.